**The `slch_` ID and importing a Claude Tag channel**

An `slch_` ID identifies a channel in Claude Tag and is not Slack's own ID. Terraform uses it to import a channel that is already set up while keeping its stored settings. Add an `import` block instead of a resource block:

```hcl
import {
  to = anthropic_beta_claude_tag_slack_channel.incidents
  id = "slch_011CZkZmRt4vNq8sHbYw2KdX"
}
```

Run `terraform plan -generate-config-out=channel.tf`, which writes a resource block with the stored settings to `channel.tf`. Review those settings and run `terraform apply`. The `import` block can then be deleted. The Claude Tag API is in beta for Claude Enterprise organizations only.